`FederationRuleMatch` is an object used in the Claude API's federation rules, and it answers the question "Does the incoming JWT qualify?" A JWT is a JSON Web Token. Every field of the object that has been populated must pass for the token to qualify. Fields that are omitted from the object are skipped and play no part in the result.